**In other tools, customizing a child object forks its whole config. Should I copy the workspace's Claude Tag values into each channel I touch?**

No copying is needed. Claude Tag works out inheritance separately for every setting, so storing one value on a Slack channel has no effect on how the others are inherited.

Suppose the workspace has Claude turned off and names a model. An Update Slack Channel request with this `settings` object turns Claude on in that channel alone:

```json
{
  "settings": {
    "enabled": true
  }
}
```

The channel stores no `model`, so the workspace's model continues to apply there. One setting isn't inherited in any case: `reply_mode` uses only the channel's own value. The Claude Tag API is a beta for Claude Enterprise organizations only.